Reading, updating or merging a pull request on GitHub's official remote Model Context Protocol (MCP) server takes a PR number: `pull_request_read`, `update_pull_request` and `merge_pull_request` use the number that `create_pull_request` returns. Stripe's official remote server works the same way with customers, as `create_invoice` and `list_subscriptions` take the customer id produced by `create_customer`. SEP-2567 (created 2026-03-11) lists these two servers to show that creating a resource and then operating on its ID, the basis of explicit state handles, is already deployed.